Losing a `wag` credential is a possible result of a restore when a self-hosted Claude Managed Agents upgrade is rolled back. This vault credential belongs to workload authorization grants (beta), where the server obtains an OAuth access token for an agent to use with an MCP server. Its removal doesn't end traffic to that MCP server. Sessions go on calling it, either with another credential or without one.